**`dreams.*` routes and roles**

Five IAM permissions make up `dreams.*` on Claude Models on Google Cloud (Anthropic managed). They apply to Dreams, a research preview feature for which access must be requested.

| Permission | Route | Roles |
| --- | --- | --- |
| `dreams.create` | `POST /v1/dreams` | Admin, User |
| `dreams.get` | `GET /v1/dreams/{dream_id}` | Admin, User, Viewer |
| `dreams.list` | `GET /v1/dreams` | Admin, User, Viewer |
| `dreams.archive` | `POST /v1/dreams/{dream_id}/archive` | Admin, User |
| `dreams.cancel` | `POST /v1/dreams/{dream_id}/cancel` | Admin, User |

Viewer is limited to the two read permissions.